"GitHub Assistant" is the agent that the Go SDK's MCP example for Claude Managed Agents (beta) creates. It runs on the model `claude-opus-5-6`, supplied as the `ID` of `anthropic.BetaManagedAgentsModelConfigParams`. Its one MCP server is GitHub's, declared under the name `github` at `https://api.githubcopilot.com/mcp/`. The excerpt shows those three fields; the full agent also has a `Tools` list, and the GitHub credentials go in a vault.

```go
Name: "GitHub Assistant",
Model: anthropic.BetaManagedAgentsModelConfigParams{
    ID: "claude-opus-5-6",
},
MCPServers: []anthropic.BetaManagedAgentsURLMCPServerParams{{
    Name: "github",
    URL:  "https://api.githubcopilot.com/mcp/",
}},
```